**Invariants I8 and I9 in validate-plugins**

I8 and I9 belong to the set of security and policy invariants in `validate-plugins`, the CI action for Claude plugin marketplace repositories in anthropics/claude-plugins-community. Under I8, a vendored `source` path must exist and contain `.claude-plugin/plugin.json`. Under I9, all string fields under `source` must contain no shell metacharacters. The default `warn-invariants` value, `"I1 I3 I5 I8"`, makes I8 a warning instead of an error.